**Where meeting number, password and tokens are stored**

The meeting number, display name, password and tokens used with the Zoom Meeting SDK for Windows share one structure. The number is `meetingNumber`, a `UINT64`. The display name is `userName`, the meeting password is `psw`, and the personal link name is `vanityID`. A Zoom Access Key goes in `userZAK`, and the app privilege token for raw data goes in `app_privilege_token`. The fields `customer_key`, `webinarToken` and `onBehalfToken` complete the set of `const wchar_t*` strings. The Zoom plugin in Anthropic's knowledge-work-plugins repository names this structure `JoinParam4WithoutLogin`.